Noor is writing the Claude Code policy for a travel company and has two similarly named settings in her notes. Developers have told her they depend on hooks in their own settings files, and she doesn't want to disable those by accident while blocking user-installed mods, the plugins that run code inside Claude Code.

She needs `allowManagedModsOnly`. It is an option on the built-in guard, the policy mod Claude Code loads ahead of users' mods, and it is set in managed settings under `pluginConfigs`, keyed by `cc-plugin-sec-default@builtin`. Claude Code then refuses users' own mods, so none of their hooks run, while users' settings hooks, status lines, and `/goal` keep working.

`allowManagedHooksOnly` reaches further. Only the organization's mods and the mods built into Claude Code load, and hooks in users' own settings files are blocked too. That would break what her developers rely on.